Keeping model inference in one specific geography on Claude Platform on AWS is done request by request. An application that wants its Claude calls to run in a chosen geography states that on each API request it sends to this Anthropic-operated platform. The parameter that carries the choice is named `inference_geo`.